A workspace limit is not sufficient on its own to restrict one team's spend on Claude Models on Google Cloud (Anthropic managed). IAM roles granted on a Google Cloud project let the team use every workspace in it, so the team isn't confined to the limited workspace. The working approach is to give the team its own Google Cloud project, then set a limit for that project's Anthropic organization.